To print Claude's answer as a single string in Python, collect only the text blocks from the Messages API response and concatenate them. A small helper does it in one line, skipping any block that is not of type `"text"`:

```python
def get_text(response):
    return "".join(block.text for block in response.content if block.type == "text")
```

The argument is the object returned by `client.messages.create` in the Anthropic Python SDK. The loop runs over its `content` attribute, tests `block.type`, and reads `block.text` from the blocks that match.